`recordingQueue` is the Redis-backed job queue in the Zoom plugin's Recording Download Pipeline guide. It comes from the `bull` package, is named `recording-uploads`, and connects to `process.env.REDIS_URL` or a placeholder Redis address. Its `process` handler takes `file`, `meetingUuid` and `topic` from `job.data` and passes them to `downloadWithRetry`, the function that copies a recording to S3 with retries.

```javascript
const Queue = require('bull');
const recordingQueue = new Queue('recording-uploads', process.env.REDIS_URL || 'redis://YOUR_REDIS_HOST:6379');

recordingQueue.process(async (job) => {
  const { file, meetingUuid, topic } = job.data;
  return await downloadWithRetry(file, meetingUuid, topic);
});
```